The `policy-monitor` skill in the privacy-legal plugin of Anthropic's claude-for-legal repository has a sweep mode that scans saved outputs for practices the privacy policy does not reflect. Every time the sweep runs, it updates the **Last policy sweep** entry under the `## Outputs` heading of the plugin's configuration file:

```
~/.claude/plugins/config/claude-for-legal/privacy-legal/CLAUDE.md
```

Because that entry is refreshed on each run, the following sweep only looks at new files, meaning those added to the outputs folder since the recorded date.